A designer often types quick promises into chat and email and then forgets to write them down. By Friday he cannot recall what he owes to whom.

The `--comprehensive` mode of the `update` skill in Anthropic's productivity plugin tells Claude to compare his recent activity against `TASKS.md`, the plugin's task list, and surface action items that aren't tracked. He runs `/productivity:update --comprehensive`. The skill's sample output lists possible missing tasks: a chat message saying "I'll send the updated mockups by Friday", an email saying "I'll review the API spec this week", and a recurring meeting, "Phoenix Standup", for which no Phoenix tasks are active. The two messages come with the question "Add to TASKS.md?", and the meeting with "Anything needed here?". Nothing joins the list automatically, because the skill leaves it to the user to pick which items to add.